A demand letter needs a full letter layout, running in order from the letterhead or sender address block through the date, recipient address block, Re: line, salutation, body and closing to a signature block taken from the intake. In Anthropic's claude-for-legal repository, that document is saved as a versioned Word file under the demand's slug:

```
~/.claude/plugins/config/claude-for-legal/litigation-legal/demand-letters/[slug]/draft-v[N].docx
```

The skill responsible is `/demand-draft` in the litigation-legal plugin, which calls the `docx` skill to produce it and treats this file as its primary output.